**A heavily used skill with no overage attributed**

A skill can see steady use and still have $0 of overage allocated to it, when that usage falls within members' included seat allowances and therefore bills nothing. Where overage does occur, it is tied to skills request by request for Claude Code, Cowork and Office Agent, and approximated from the proportion of skill-invoking messages for claude.ai chat. The field built this way is `estimated_overage_spend`, which the Claude API returns from Get Skill Usage (`GET /v1/organizations/analytics/skills`, Claude Enterprise plan, `read:analytics` scope). Treat it as an estimate and do not use it as a billing number.